**Loading a subfolder's skills under the Bash sandbox**

A developer starts Claude Code at a repository's root with the Bash sandbox on and finds that skills in `packages/web/.claude/skills` aren't loaded. Two actions load them: starting Claude Code in `packages/web`, or moving there with `/cd`.

```text
/cd packages/web
```

This follows from the change to nested skill loading in version 2.1.319, dated November 6, 2026, which affected `.claude/skills` folders below the starting folder while the Bash sandbox is on.